# Decision guide: changing a running session in the TypeScript Claude Agent SDK

Four things that a host application may want to change mid-session are the model, the effort level, the plugins and the system prompt. Each follows its own rule.

| You want to | Use | Release | What that release did |
|---|---|---|---|
| Switch to a model id that the CLI doesn't know locally | `setModel()` | 0.3.268 | Confirmed the id with the API the first time a session uses it, where it previously refused the id as unrecognized |
| Save an effort level | `updateSettings()` with the `'userSettings'` source | 0.3.277 | Accepted only `effortLevel`, saved for the session's current model as `/effort` saves it |
| Reload plugins without losing the prompt cache | `holdOnCacheImpact: true` | 0.3.268 | Held a reload that would invalidate the session's prompt cache |
| Have the system prompt rendered per request | `snapshot: false` | 0.3.267 | Kept per-request rendering once recording became the default |

**Effort belongs to a model.** Because the value is saved for the current model, switch models first when the effort level is meant for the new one. The `'userSettings'` source takes no other setting.

**Plugins.** The control request is `reload_plugins` and its field is `hold_on_cache_impact`. On a `Query` object the call is:

```ts
query.reloadPlugins({ holdOnCacheImpact: true });
```

**System prompt.** Version 0.3.267 turned `systemPrompt` recording on by default for custom prompts and appends. Under recording, a prompt changed mid-session takes effect at the next compaction. Keep the default if that delay is acceptable, and pass `snapshot: false` if the host relies on per-request rendering.